**`~/.zshrc` and `~/.bashrc` in Claude Code**

`~/.zshrc` or `~/.bashrc`, whichever is your shell's startup file, supplies the shell setup for Claude Code's Bash tool. Claude Code sources the file in a non-interactive shell and captures the aliases, functions, and shell options it finds there. Commands that Claude runs with the Bash tool then use that captured setup. It is one of the two kinds of state that can persist across Bash commands, alongside the working directory, since separate commands don't share a shell process.